"Recording and Download URL Auth Errors", an entry in the Zoom plugin's phone reference, includes two pieces of advice on how to fetch Zoom Phone recordings. Code that follows a recording's `download_url` should handle redirects while preserving auth headers where needed. It should also keep a fallback retry path for temporary scope or permission regressions. The Zoom plugin is a partner-built Claude plugin in the anthropics/knowledge-work-plugins GitHub repository.